**For the Cowork renewal audit, do I need both Gong and Zendesk connected? I thought they'd both just be one-click and required.**

They play different roles and are set up differently. In a Claude Cowork renewal risk audit, the Gong connector reads the last QBR (quarterly business review) and the recent call sentiment for each account, which feeds the sentiment part of the score. Zendesk is optional, and you add it as a custom connector. With Zendesk connected, Cowork factors open and recently escalated support tickets into the risk score. You set up connectors under Customize → Connectors in Cowork, and you control their permissions and access.